**The `causes` array in Claude Code's `last_miss_cause`**

`causes` is an array within `prompt_cache.last_miss_cause`, an object in the JSON that Claude Code (v2.1.260 or later) passes to status line scripts. It holds one or more names for the likely cause of the most recent prompt cache miss. Examples of those names are `tools_changed`, `system_prompt_changed`, `ttl_expired_5m`, and `likely_server_side`. A script should be ready for several entries, because a single miss can have more than one cause listed.

```bash
input=$(cat)
echo "$input" | jq -r '.prompt_cache.last_miss_cause.causes // empty'
```